Long sessions in a quiz-authoring tool die for an odd reason. The developer counts every unparseable tool input and gives up on the third, even when those failures were dozens of good turns apart. Her earlier version had no limit at all.

The tool uses Claude Opus 5.6 through the Claude API's Python SDK with eager input streaming, which streams tool arguments as they are generated. JSON the SDK cannot parse raises `ValueError` from the stream. The retry cap belongs on consecutive failures of one turn, so the counter resets after each success:

```python
json_retries = 0
while True:
    try:
        with client.messages.stream(
            model="claude-opus-5-6", max_tokens=64000, tools=tools, messages=messages
        ) as stream:
            for event in stream:
                ...
            response = stream.get_final_message()
        json_retries = 0
    except ValueError:
        json_retries += 1
        if json_retries > 2:
            raise
        continue
    ...
```

Once the counter exceeds 2, the error is re-raised. API errors are not `ValueError`; they propagate past this guard without being retried by it.